**Decision Guide: Fine-Tuning or RAG on the Claude API?**

A developer wants answers from Claude that reflect a company's product catalog or a specialist field. Two techniques usually come up.

*Fine-tuning* trains an already pretrained model further on extra data, so that it mimics the patterns of that dataset. It can suit adaptation to a domain, a task or a style of writing, provided the data and the possible effects on performance and bias are weighed carefully. The Claude API does not currently offer fine-tuning. A customer who wants to explore the option should ask their Anthropic contact. Claude is also not a bare language model: it has already been fine-tuned to be a helpful assistant.

*Retrieval augmented generation (RAG)* pairs information retrieval with generation. When a query arrives, relevant material is fetched from an external knowledge base or document set and handed to the model with the query.

| Need | Direction |
|---|---|
| Up-to-date information | RAG is particularly useful here. |
| Explicit citation of sources | RAG is particularly useful here. |
| Domain-specific knowledge | RAG fits, and fine-tuning can also adapt a model to a domain. |
| A model trained on your writing style | This is a fine-tuning use, so ask your Anthropic contact. |

RAG gives the model information beyond its training data. That lessens its dependence on memorization, improves factual accuracy and grounds responses in evidence. One condition applies before choosing it: results depend on how good and how relevant the knowledge base is, and on the quality and relevance of what actually gets retrieved at runtime.